An integration test for a comic publisher's lettering tool passes when stepped through in a debugger and fails at full speed. It waits for the agent to go idle, asks for the output files at once, and gets nothing back.

Timing explains it. In Claude Managed Agents there is a brief indexing lag, roughly 1 to 3 seconds, between the `session.status_idle` event and the moment files written to `/mnt/session/outputs/` appear in `files.list`. An empty list right after that event can mean the files aren't indexed yet, so the call should be retried once or twice. With the Python SDK and the Managed Agents beta:

```python
import time

for attempt in range(3):
    files = client.beta.files.list(
        scope_id=session.id,
        betas=["managed-agents-2026-04-01"],
    )
    if files.data:
        break
    time.sleep(2)
```

This loop makes the first call plus up to two retries, pausing after each empty result.